The computer use tool on Amazon Bedrock, a platform listed separately from Amazon Bedrock (bedrock-runtime), lets Claude control a desktop with screenshots, mouse, and keyboard through the Messages API. It is available there for Claude Fable 5.1, Mythos 5.1, Fable 5, Mythos 5, Opus 5.5, Opus 5, Opus 4.8, Sonnet 5.5, Sonnet 5, and Haiku 5.5. Beta status on this platform covers only two models, Claude Opus 4.7 and Claude Haiku 4.5.